While Claude composes a long database query as the argument of a tool call, users of an analytics notebook see nothing move. The developer tried `$event->delta->partialJson` to preview the arguments live, and the spelling is wrong.

In the Anthropic PHP SDK, tool input streams in deltas (incremental pieces) of class `InputJSONDelta`, and the fragment is in the property `partialJSON`, with `JSON` in capitals. With that class and `RawContentBlockDeltaEvent` imported, the loop over a `createStream` result looks like this:

```php
foreach ($stream as $event) {
    if ($event instanceof RawContentBlockDeltaEvent && $event->delta instanceof InputJSONDelta) {
        echo $event->delta->partialJSON;
    }
}
```

These fragments suit a live preview. For running the tool, `MessageAccumulator` supplies the parsed input on the final message; input that isn't valid JSON comes back empty, so validate it first. On `->beta->messages`, the classes are the `Beta`-prefixed ones in `Anthropic\Beta\Messages`.